`betaZodTool({ name, description, inputSchema, run })` takes four fields and produces a tool that the Claude Managed Agents (beta) session tool runner, `client.beta.sessions.events.toolRunner`, can execute in TypeScript. `name` matches the custom tool declared on the agent, `inputSchema` is a Zod object describing the input, and `run` is an async function whose return value is the result.

```typescript
import { betaZodTool } from "@anthropic-ai/sdk/helpers/beta/zod";
import { z } from "zod/v4";

const runTests = betaZodTool({
  name: "run_tests",
  description: "Run the test suite",
  inputSchema: z.object({ test_path: z.string() }),
  run: async () => "All 42 tests passed.",
});
```